SigV4 signing with AWS credentials authenticates the example request to the beta Archive a Memory Store endpoint for Claude Managed Agents on Amazon Bedrock. The request is addressed to the regional host `https://bedrock.$AWS_REGION.amazonaws.com`. In curl, `--aws-sigv4` names the region and the `bedrock` service, `--user` supplies the access key ID and secret access key, and the `x-amz-security-token` header carries the session token:

```bash
--aws-sigv4 "aws:amz:$AWS_REGION:bedrock" \
--user "$AWS_ACCESS_KEY_ID:$AWS_SECRET_ACCESS_KEY" \
-H "x-amz-security-token: $AWS_SESSION_TOKEN"
```